Two vendors expect their keys in different places: the National Park Service API at `developer.nps.gov` wants an `X-Api-Key` header, and Windy at `api.windy.com` wants `"key": ...` inside the JSON body. The road trip planner quickstart for Claude Managed Agents meets both needs with credentials of the same type in the same vault, `NATIONAL_PARK_SERVICE_API_KEY` and `WINDY_API_KEY`, whose values stay hidden from the model. Their opposite `injection_location` settings, header and body, are hardcoded in the script `agents/setup.sh`.